While reading the messages streaming out of her agent, Noor spots an object she didn't expect. It says the app driving the session didn't respond. Her app is the one driving it, and she had noticed it hanging near the end of a run.

The object is an `SDKInformationalMessage` from the Claude Agent SDK. It appears in the message stream the first time a `Stop` or `SessionStart` hook callback times out in the main session. A hook callback is code that runs on an agent event, and Claude Code cancels it once it exceeds its timeout.

Counting these messages won't tell Noor how many timeouts occurred. While her app stays unresponsive, at most one such message arrives per hook type. She looks at why her `Stop` callback hangs, and can set a higher `timeout` on its `HookMatcher` if it needs more time.